**Do I have to create a trail to see Anthropic assuming my IAM roles?**

*Newish to AWS. We just hooked an S3 bucket up as customer-owned storage.*

You don't. With an Amazon S3 bucket under Enterprise Frontier Safeguards (beta), AWS CloudTrail writes a record in your account every time Anthropic assumes one of your roles. Open CloudTrail **Event history**, which holds those records for 90 days without any setup. Select `us-east-2`, since **Event history** displays a single AWS region at a time.

Each record includes a source identity that names the kind of work being done, and all later calls in the same session carry it as well. Reads, writes and deletes of objects aren't part of this view.